**Q: I assumed Claude Motion was an AI video generator. Can I get a realistic clip of a presenter walking through our office?**

That isn't something Claude Motion makes. The feature, in beta on Team and Enterprise plans, has no video generation model behind it, so realistic footage and realistic people are outside what it creates. Claude instead writes code that animates text, charts, shapes, and images, and the result plays like a short video. An explainer for an all-hands, an animated chart for a board deck, or a walkthrough of setup steps for new customers suits it well. A lifelike presenter in an office does not.